Moving a traced application off the Claude API and onto a cloud offering raises the question of whether its SDK spans survive the move. On the Claude API, OpenTelemetry tracing in the Anthropic SDK covers the Messages API and Managed Agents for every model. Two other platforms keep exactly that coverage: Claude Models on Google Cloud (Anthropic managed) and Claude Platform on AWS. On either one, both APIs stay available for SDK tracing with no model restriction.